A film archive submits subtitle-timing jobs to an agent on Friday and collects results on Monday. One job ends after three reels with "Next, I'll …", and another closes on "Shall I apply this?" The developer never minded these pauses while testing at the keyboard.

Claude Fable 5.1 sometimes describes its next step without taking it, or asks permission for a step the original request already covered. In pair programming and other human-in-the-loop work, where a person is following along, that fits: the user types "continue" or "go ahead." The weekend jobs are a complex asynchronous workload, and there the pause leaves the model's long-horizon capability, its ability to run very long tasks, partly unused.

The remedy is a system prompt nudge not to end the turn before the work is done. The recommended autonomy block, which begins "You are operating autonomously.", keeps most of that effect by itself.